# How to defer unused tool definitions in the Claude API

Each tool definition attached to a Claude API request counts as input on every turn, whether or not Claude calls the tool. Connecting a few MCP servers can bring the total to hundreds of definitions. Tool search with deferred loading addresses this by loading a definition only when it is needed.

1. **Pick the tools to leave loaded.** Choose the 3 to 5 that the agent uses most. Claude can call these directly, with no search step first.
2. **Mark the rest `defer_loading`.** These extras sit behind tool search.
3. **Defer whole MCP toolsets.** For a server attached through the MCP connector, one setting covers its toolset:

   ```text
   default_config: {defer_loading: true}
   ```

4. **Put the tool search tool in the request.** In Anthropic's test on an earlier Claude model, a public GitHub MCP server's toolset was deferred with no tool search tool present, and not one run called that server's tools.

## What to expect

Anthropic measured an issue-triage agent on that same earlier model. The agent had two tools of its own plus a catalog of real definitions from public MCP servers, up to 502 tools in total.

| Setup | Run cost as the catalog grew to 502 tools |
| --- | --- |
| All definitions loaded | Rose from $0.55 to $1.02 |
| Extras deferred behind tool search | Flat, about $0.56 |

The rising cost tracked the schema tokens on each request. Accuracy landed in the same range under both setups, and the model never called a wrong tool. At that scale the penalty for unused definitions was financial and correctness was unaffected. Deferring the GitHub toolset through the MCP connector also lowered run cost with accuracy unchanged.